To play or save audio received from the Zoom Video SDK, the example in the Zoom plugin's Linux guide gathers four values: the 16-bit PCM samples, their byte length, the rate in Hz, and whether the audio is mono (1) or stereo (2). They come from `GetBuffer()`, `GetBufferLen()`, `GetSampleRate()` and `GetChannelNum()` respectively, all methods of `AudioRawData`.

```cpp
void onMixedAudioRawDataReceived(AudioRawData* data) override {
    char* buffer = data->GetBuffer();
    unsigned int len = data->GetBufferLen();
    unsigned int sampleRate = data->GetSampleRate();
    unsigned int channels = data->GetChannelNum();
    PlayAudio(buffer, len, sampleRate, channels);
}
```